A runbook at a translation agency lists terminal commands for linking a Google Cloud bucket to a Claude workspace and for unlinking it later. The author is unsure which commands need an extra option for the beta feature and which work as typed.

The runbook covers customer-owned storage in Enterprise Frontier Safeguards (EFS), a Claude Platform beta that keeps a workspace's Sealed Safety Data in the customer's bucket. The `ant` CLI splits the work by request type. For External Storage requests, which handle Anthropic's record of the bucket, it sends `anthropic-beta: efs-2026-10-01` unprompted. For workspace requests that set `inference_data_privacy`, such as attach and detach, it does not.

Those two runbook entries therefore each get this flag:

```bash
--beta efs-2026-10-01
```

The credential and the `anthropic-version` header need no flag, because the CLI sends them on these requests.